Seven calendar days, counted from the sponsor's initial receipt of the information, is the longest a sponsor may take to notify FDA of a suspected adverse reaction that is unexpected and either fatal or life-threatening. Notice is due as soon as possible within that limit. Section 8.3.6 of the FDA clinical protocol template in Anthropic's clinical-trial-protocol skill attributes this deadline to 21 CFR 312.32(c)(2).